**One identifier on AWS, two on Google Cloud**

An AWS account ID is the single cloud identifier to collect when your customer uses Amazon S3. Google Cloud Storage calls for a pair, so a reply that contains only the project ID is missing the project number. In both cases the customer also sends you the bucket's region and its name, which should be a new one. These are the bucket details that a Claude Platform organization gathers to register a customer's own bucket for Enterprise Frontier Safeguards (EFS).